To cache a Claude Messages API prompt without deciding which content block should carry a marker, put `"cache_control": { "type": "ephemeral" }` at the top level of the request body. The API finds the last block that can be cached and sets the breakpoint there, so content up to and including that block is cached. This one-field approach is called automatic caching; Amazon Bedrock (`bedrock-runtime`) is the only platform lacking it.